**Questions and answers: Claude Haiku at Zapia**

*Which model served most Zapia users?*
Zapia, the messaging-app AI assistant that BrainLogic launched for Latin American consumers, sent most of its traffic to Claude Haiku. Anthropic's case study describes Haiku as the smallest and fastest model in the Claude family and does not specify a version. According to BrainLogic CTO Nicolás Loeff, smaller models like Haiku handled almost 99% of the traffic.

*Why use a small model?*
It gave quick responses while keeping spending in check. Loeff said: "We spend a lot of energy trying to handle as much traffic as possible in each layer to control costs."

*How much traffic was involved?*
The case study reports hundreds of thousands of messages per hour and growth of 2.5 million users across Latin America in Zapia's first year, using Claude on Google Cloud.

*How did the team judge the quality?*
Haiku's performance impressed it. Juan Olloniego, Head of Engineering at BrainLogic, said: "The reasoning is high quality for Haiku. We didn't expect smaller models to perform so close to the larger ones."

*What did users think of Zapia?*
Over 90% of their feedback was positive, by the case study's account.

*How much work was the Claude integration?*
Olloniego said it took a couple of days plus testing and "worked out of the box." He described it as quick, with minimal prompt engineering (the tuning of the instructions given to a model) and high-quality outputs.